**Troubleshooting: `axt-verify` fails when checking more than one child organization**

*Applies to:* the Access Transparency transparency log (beta), read through the Compliance API with a parent-organization key and checked with `axt-verify`, Anthropic's open-source verifier (https://github.com/anthropics/axt-verify).

**Symptom 1.** The first child verifies cleanly, but the second exits with status `2`, a usage or configuration error.

*Likely cause:* both runs point `--state` at the same file. One listed cause of status `2` is a state file that belongs to another origin. An origin is the fixed string that names a log, `axt.anthropic.com/<organization UUID>`, and it differs for every child.

*Fix:* verify each child separately and give each verification a state file of its own.

**Symptom 2.** `axt-verify events FILE`, run on one Activity Feed export that spans several children, fails many events.

*Likely cause:* any event whose `organization_uuid` differs from the UUID passed with `--org` fails.

*Fix:* split the export by organization, then check each part with the matching `--org`.

**Why both happen.** One credential makes the children look like a single target, but their logs are independent. A child's log, its origin and its saved checkpoint (the signed commitment to that log's entries kept from an earlier run) belong to that child alone.

**What you do not need to change.** Issuing a key per child is not the remedy. The parent key is sufficient, because it can read any enrolled child's log through the `organization_id` parameter.